Marisol translates contracts from Spanish to English as a freelancer, and twice this month Claude stopped her mid-document the night before a delivery because she had used up what her Pro plan includes. She had been waiting out the block and finishing at dawn.

Usage credits fix this. They are available to individuals on the paid Claude plans: Pro, Max, and Ultra. Once Marisol reaches one of her plan's included usage limits, Claude switches her to pay-as-you-go, consumption-based pricing at standard API rates instead of blocking her, and she can keep translating. She turns the feature on in Settings > Usage and buys credits there. The cost is not part of her Pro subscription. Usage credits are charged separately and show up as additional charges on her bill.